**I'd like department heads to watch their teams' Claude usage. Must I make them Admins?**

No. A departmental "group owner" who reviews usage and answers team questions in Claude Enterprise needs neither the Owner nor the Admin role. Create a custom role with the Analytics (Can view) admin permission, optionally add Billing (Can view) so they can see the Usage page, and assign it to a small "usage reviewers" group.

Two conditions apply. Admin permissions only work for members whose role is set to Custom, and Analytics view access is organization-wide, so reviewers aren't limited to their own group's data. To give someone a view of just their team, let them run smart reports scoped to their groups.